`claude_chat_viewed` is logged in the Claude Compliance API Activity Feed each time a Claude app loads a chat from Anthropic's servers. Its siblings in the `claude_*_viewed` family, such as `claude_file_viewed` and `claude_project_viewed`, work the same way. The trigger is a load, which does not establish that a person looked, and repeat loads are all recorded. Web, desktop and mobile apps load at different moments, at times in the background, and may display a cached copy with no load. Totals therefore differ across platforms and match neither messages sent nor screens viewed.